**Two imports, one type name: why the C# compiler cannot choose**

When the same unprefixed name is visible from both the beta and non-beta message namespaces of the Anthropic C# SDK, the compiler has no way to pick one. `MessageCreateParams` is the typical case, since each namespace defines it. A file written for beta Claude API calls avoids the clash most safely by importing `Anthropic.Models.Beta.Messages` alone and leaving out `Anthropic.Models.Messages`. The error that signals this ambiguity is CS0104.

```csharp
using Anthropic.Models.Beta.Messages;   // the only messages namespace imported
```